**Checking that domain lists landed on the new agent**

To see which web restrictions a newly created agent carries, read them from the object that the create call returned. In Claude Managed Agents (beta header `managed-agents-2026-04-01`) with Python, the web tool settings belong to the toolset of type `agent_toolset_20260401`, found among `agent.tools`. Its `configs` attribute holds the per-tool entries, and each entry offers `to_dict()` for printing as JSON.

```python
import json

# agent is the return value of client.beta.agents.create(...)
for tool in agent.tools:
    if tool.type == "agent_toolset_20260401":
        print(json.dumps([config.to_dict() for config in tool.configs], indent=2))
```